commerce-builder, the Claude Code plugin for building shopping and merchant agents in Anthropic's anthropics/commerce-agents repository, installs in two steps. The first adds the marketplace and the second installs the plugin from it:

```bash
claude plugin marketplace add anthropics/commerce-agents     # or the path of a local clone
claude plugin install commerce-builder@claude-commerce-agents
```

In the first command, the path of a local clone can replace the repository name. The install target in the second command is written `commerce-builder@claude-commerce-agents`.